**First match wins: `type`, directory, file name**

The kind check that `ant apply` (`ant` CLI 1.30.0 or later) runs while walking a directory stops at the first rule a file satisfies:

1. a top-level `type` field
2. the directory directly containing it: `agents/`, `environments/`, `memory_stores/`, `deployments/` or `vaults/`
3. a name starting with the kind, like `environment_staging.md`

Rule 3 never identifies a Claude API vault. `vault_staging.yaml` gets no kind from its name, because other tools call their secrets files `vault.yml`. Use `vaults/` or `type: vault`; vault files need CLI 1.34.0 or later.